When an application does not contain enough to judge a requirement, the candidate should get a follow-up question instead of being turned away. For that case the screener records a dash (—) in place of a 0-to-3 score, which sends the person to the "cannot assess" band and is kept distinct from a zero. This marker belongs to the rubric scale of hiring-screener, a skill in Anthropic's Small Business plugin.